**Featuring artifacts versus controlling the feature**

An Admin on a Claude Team or Enterprise plan may be able to feature an artifact or remove one, yet have no permission to switch the whole feature off or look at its usage. Owners and the Primary Owner can do all of this, including turning the feature on, while the User role can do none of it. This split of permissions applies to Explore (beta).